**Q: Which columns appear on the income statement from Anthropic's finance plugin, and what units are the numbers in?**

The income statement template in the financial-statements skill, part of the finance plugin in Anthropic's knowledge-work-plugins repository, uses a standard multi-column format with six columns of figures:

1. Current Period
2. Prior Period
3. Variance ($)
4. Variance (%)
5. Budget Amount
6. Budget Variance ($), headed "Budget Var ($)"

The header reads "(in thousands, unless otherwise noted)", so amounts are in thousands by default. Not every row fills all six columns. The template leaves the two budget columns blank for the other income (expense) lines, income before taxes and income tax expense.